**Keeping variables encrypted for local sessions and dev servers**

To have environment variables stored encrypted on your machine and supplied to both local sessions and dev servers in Claude Desktop's Code tab, use the local environment editor. Type each variable on its own line in `KEY=value` form, then press the **Save changes** button. Two conditions apply afterward. A dev server won't have the new values until you restart Desktop. Also, where Desktop assigns a variable on its own, as it does with `ANTHROPIC_BASE_URL`, its value can override the one you entered.